`https://kubernetes.default.svc.cluster.local` is the value that kubeadm clusters typically give the `--service-account-issuer` flag on kube-apiserver, the Kubernetes API server. Claude API Workload Identity Federation (WIF) on Kubernetes requires this flag to be configured, and most distributions set it by default. A developer who has no direct access to the API server configuration can ask the platform team to confirm which value the cluster uses.